`"direct"` and `"scim"` are the `source_type` values that separate editable Claude Enterprise groups from read-only ones. A `"direct"` group was made by the enterprise itself, either in claude.ai organization settings or with the Admin API, and all group endpoints work on it. A `"scim"` group was provisioned by the identity provider, which owns it. The Admin API can read that group, but a rename, a deletion or a membership change returns 400.